**Our team wants to set up tests from Claude with the Wingify plugin. My understanding is that it only reads results and can't start new campaigns. Is that right?**

No, the Wingify plugin for Claude can create campaigns as well as report on them. Its tool list includes `create_ab_campaign` for an A/B campaign and `create_split_url_campaign` for a split URL campaign. If you want to copy a campaign instead of building one from scratch, there is `clone_wingify_campaign_tool`. The plugin also offers `calculate_sample_size_tool` for working out a sample size. The two create tools are named without the `_tool` suffix that the clone and sample size tools carry.